The request that creates a Bundle is the only change in the Claude Tag API (beta, Claude Enterprise organizations only) that is unsafe to send twice. Each repeat produces another Claude Tag Bundle. The API has no `Idempotency-Key` support on any endpoint, so a key can't collapse the repeats into one. If the create request times out or returns a `5xx` error, wait a short time, list your Bundles, and check whether the new one is already there before sending the request again.